**Avoid and prefer: three efficiency contrasts in the build-dashboard skill**

Several performance recommendations in the build-dashboard skill, from the data plugin of Anthropic's knowledge-work-plugins repository, can be read as a choice between two ways of building an HTML dashboard.

| Area | Avoid | Prefer |
|---|---|---|
| Embedding a large dataset | Raw rows, aggregated in the browser | Data pre-aggregated before embedding |
| Chart updates triggered by a filter | `Chart.update()` | `Chart.update('none')` |
| Long tables | Rendering every row | Rendering one page of rows |

**Embedding.** The skill marks an array called `RAW_DATA` with 50,000 rows as "DON'T". Its "DO" version is an object called `CHART_DATA` with three keys: `monthly_revenue` (12 rows), `top_products` (10 rows) and `kpis`, which holds `total_revenue`, `total_orders` and `avg_order_value`.

**Updating.** The advice to pass `'none'` is stated for filter-triggered updates.

**Rendering tables.** The preferred pattern is a function that draws only a slice of the data:

```javascript
function renderTablePage(data, page, pageSize = 50) {
    const start = page * pageSize;
    const end = Math.min(start + pageSize, data.length);
    const pageData = data.slice(start, end);
    // Render only pageData
    // Show pagination controls: "Showing 1-50 of 2,340"
}
```

The page size defaults to 50 rows. `start` is the page number multiplied by the page size, and `end` never exceeds `data.length`. Beside the rows, pagination controls report the visible range and the total row count.